Nested `mount_path` values, meaning paths that contain a folder as well as a filename, are valid in Claude Managed Agents (beta). In the Python call below, `agent`, `environment` and `file` are objects created earlier:

```python
session = client.beta.sessions.create(
    agent=agent.id,
    environment_id=environment.id,
    resources=[
        {"type": "file", "file_id": file.id, "mount_path": "/src/main.py"},
    ],
)
```

The agent reads the file at `/mnt/session/uploads/src/main.py` in the session's sandbox. The `src` directory is created automatically, because parent directories in the path do not have to exist in advance.